`items.auto_raise` in the `anthropic_effective_spend_limits` data source of the Anthropic Terraform provider is the `auto_raise` of the limit identified by the row's `spend_limit_id`. It is `null` unless two conditions both hold: the row's `source` is the member's own per-user limit (type `user`), and that limit has an automatic raise.

```hcl
data "anthropic_effective_spend_limits" "all" {}

output "auto_raises" {
  value = [for row in data.anthropic_effective_spend_limits.all.items : row.auto_raise]
}
```